**`claude_project_ids[]`**

`claude_project_ids[]` restricts `GET /v1/organizations/analytics/usage`, the Claude API's beta Get Token Usage By Dimension endpoint, to usage in specific claude.ai Projects. It takes Project IDs, for example `claude_proj_...` or `chan_...`, and matches them exactly. Usage outside a Project never matches this filter. To break out per-Project values, add `group_by[]=claude_project_id`.

```
claude_project_ids[]=claude_proj_...&claude_project_ids[]=chan_...
```